`webinar:read:local_archiving_token:admin` is the single granular OAuth scope listed for the Zoom endpoint "Get a webinar's archive token for local archiving". The pairing appears in the granular scopes reference of the Zoom plugin in Anthropic's knowledge-work-plugins repository. Most webinar endpoints there show a base scope plus `:admin` and `:master` variants, but this entry has neither an unsuffixed base scope nor a `:master` variant.